To get a credential for the Claude Compliance API in an organization that belongs to a Claude Enterprise tenant, have someone with the primary owner or organization owner role sign in to claude.ai. That person opens **Organization settings**, then **API** (`claude.ai/admin-settings/api-access`), and goes to **Keys**. After clicking **Create key**, they enter a name, pick at least one scope, and confirm with **Create**. The result is a Compliance Access Key for that single organization.